# Upgrade checklist: where Claude Code waits for a person

Teams moving from a Claude Code version older than 2.1.196 to 2.1.200 should review five changes that concern user approval and prompts.

- [ ] **Update internal guides for the new mode name.** On July 3, 2026, version 2.1.200 began calling the "default" permission mode "Manual" in the CLI, `--help`, VS Code and JetBrains. Existing uses of `default` remained accepted, and `--permission-mode manual` and `"defaultMode": "manual"` were accepted next to it.

- [ ] **Expect questions to stay open.** `AskUserQuestion` dialogs, which put a question from Claude to the user, lost their default auto-continue in 2.1.200. An idle timeout became an opt-in choice in `/config`.

- [ ] **Separate direction from approval.** Version 2.1.198 (July 1, 2026) had subagents, the agents that receive delegated work, accept messages from their launching agent as normal task direction. Such a message still never counted as approval from the user.

- [ ] **Prepare for draft pull requests.** Here 2.1.198 removed a pause. Background agents started from `claude agents` no longer stopped to ask after finishing code work in a worktree. They committed, pushed and opened a draft PR.

- [ ] **Recognize `⏸ Pending approval`.** Version 2.1.196 (June 29, 2026) shipped a security change for MCP servers listed in `.mcp.json`. If a repository had approved its own servers through a committed `.claude/settings.json`, `claude mcp list` and `claude mcp get` no longer spawned them, and untrusted workspaces displayed that status.